The year 2017 is the starting point Prophecy gives for its work building governed, code-backed data workflows, and it names the world's largest enterprises as the customers. Carrying that engine into the AI tools teams already work with is, the company says, the role of its Claude plugin, Prophecy DataGPT.